A wedding-planning assistant was given note-keeping across chats, yet its first response never answers the couple's question. The reply stops after asking to look at a directory.

That is how the memory tool on the Claude API is meant to work. It follows the standard tool-use loop, in which Claude asks for an operation and the application performs it. With `claude-opus-5-6`, the reply ends in a `tool_use` block such as this request to view `/memories`:

```json
{
  "type": "tool_use",
  "id": "toolu_01C4D5E6F7G8H9I0J1K2L3M4",
  "name": "memory",
  "input": {"command": "view", "path": "/memories"}
}
```

The application runs that operation against its own storage and puts the output in a `tool_result` block whose `tool_use_id` matches the `id` above. It then sends the conversation back to the API so Claude can continue. The handler doing this work must reject any path outside `/memories`.